A trophy shop lets a Claude agent send jobs to its laser engraver, and every extra job ruins a brass plate. For recovery after network drops, the developer plans a simple rule: any request in the log that has no reply gets run.

That rule is unsafe with Claude Managed Agents (under `client.Beta` in the C# SDK). The engraver is a custom tool, meaning that the agent requests a call, the client's code runs it, and the client sends back a result. A client must never start the same call twice. The session's event history, read with `(await client.Beta.Sessions.Events.List(session.ID)).Paginate()`, can't enforce this alone. If the plate was engraved and the result then failed to send, the call looks just like one that is still waiting.

The client needs its own record, kept in storage that outlives it, of each call's ID and output, and it checks that record before starting anything.